**Q: Every token gets a 401 from my MCP server, even fresh ones. Where do I look?**

Decode a test token and compare its claims with the configuration of your Model Context Protocol (MCP) server:

- `iss` must be exactly the same as the issuer you configured (the setting named `ISSUER` in the MCP authorization guide's example servers).
- `aud` must contain exactly the expected audience. In those examples it is `http://localhost:3000/mcp`.

Check as well that the clocks of the MCP server and the authorization server agree.

If the token isn't a JWT, it needs opaque-token handling instead. Use the authorization server's SDK or validation API if it has one, or token introspection if the authorization server supports it.